**`is_error: true` with `url_not_allowed`**

`is_error: true` on an `agent.tool_result` event, together with content that names `url_not_allowed`, marks a `web_fetch` call for a URL that the tool's domain list does not allow. This applies to Claude Managed Agents (beta header `managed-agents-2026-04-01`), where the list is `allowed_domains` or `blocked_domains` on the tool's config entry. The error result is returned to the agent. `web_search` handles the same situation differently: results that its domain list does not allow are omitted.